**HubSpot, Google Drive and BigQuery connectors for an ad recap**

Three connectors are suggested for an ad performance recap in Claude Cowork, where a connector lets Cowork work directly with an outside system. The HubSpot connector pulls campaign performance and attribution so that the recap ties spend to pipeline. Google Drive is suggested as well. BigQuery is optional: it queries ad-platform and GA4 data from the user's warehouse instead of relying on pulled exports.